The `cold-start-interview` skill of the privacy-legal plugin (Anthropic's claude-for-legal repository) adds referral advice for non-lawyers without regular attorney access. It calls the professional regulator's referral service the fastest starting point for finding a licensed legal professional: the state bar in the US, the SRA or Bar Standards Board in England & Wales, the Law Society in Scotland, Northern Ireland, Ireland, Canada or Australia, or the local equivalent. Many offer free or low-cost initial consultations, it says. Small businesses are pointed to local law school clinics and SCORE mentors, and individuals to legal aid organizations.